Progress updates are the Claude Platform feature for giving users a status line between tool calls with no reasoning on screen. They serve a different need from interleaved thinking, which is Claude's reasoning about a tool result before its next call or answer. A developer who wants to read that reasoning looks at thinking blocks, while one who only wants to keep users informed as the loop runs uses progress updates.